freee-api-skill is the skill included in the freee plugin, freee's official entry in the Claude plugin marketplace on claude.com. Its description says that it works together with freee-mcp and freee-sign-mcp. The skill appears under "What's included" on the plugin's listing, and it supplies detailed API references and usage guides for freee products.